To help below-level students think through an English language arts task without being handed the answer, a differentiated lesson can rely on annotation cues, vocabulary supports, graphic organizers and sentence supports. Hints that give the answer away are ruled out entirely, and so is swapping in simplified content. These requirements make up the core of R4, the below-level scaffolds rule in `references/ela.md` of the `k12-lesson-differentiation` skill, published by Anthropic.